The maintainer of an open-source monorepo writes a command-line helper in which Claude runs package tests in the background. After the conversation ends, test work carries on, and quiet exits leave an empty message in the history.

Anthropic's Python async tool loop tutorial for the Claude Messages API addresses both in the second half of `end_running_calls()`. By then, `unsent` holds the final results that were never sent plus a `failed` result for each stopped call:

```python
running.clear()
packages.clear()
stop.set()
executor.shutdown(wait=False, cancel_futures=True)
if unsent:
    add_results(unsent)
```

Clearing `running` and `packages` empties the records of open calls. The `stop.set()` and `executor.shutdown` lines halt the background work. The `if` means that `add_results`, the helper that stores results in `messages`, is called only when something needs storing.